# Troubleshooting: a Message Batch deletion on the Claude API does not succeed

**Symptom.** You tried to delete a Message Batch through the Claude API and did not get HTTP 200.

**Check the method and the path.** Deletion uses `DELETE /v1/messages/batches/{message_batch_id}`. The final segment, `message_batch_id`, is a string path parameter that must hold the ID of the Message Batch, for example `msgbatch_013Zva2CMHLNnXjNJJKqJ2EF`. In a shell script, verify that the variable holding the ID is set.

**Check whether the batch is still running.** Only Message Batches that have finished processing can be deleted. The route for an in-progress batch starts with canceling it.

**Read the error code in the response body.** Two codes are specific entries for this endpoint, and they share a status, so the HTTP status alone cannot tell them apart. Look at the value of `error.details.error_code`:

| `error.details.error_code` | HTTP status |
| --- | --- |
| `claude_code_key_creator_not_member` | 400 |
| `organization_on_hold` | 400 |

**Allow for other failures.** Those two codes are not the full set of possible errors. Every Claude API method, this one included, can also return the general HTTP errors. A failed deletion that shows neither code may be one of those, so log the status and the whole body when you investigate.